**Worked example: reading 45 pages with Lyrenth**

Suppose a researcher has 45 public URLs to read through Lyrenth, the web-reading plugin in the Claude marketplace. She starts by getting the free API key at https://lyrenth.com/signup, a step that Lyrenth's listing estimates at about a minute.

*Counting the calls.* The `read_url` tool reads one page, so covering the list that way would take 45 calls. The `read_urls` tool accepts up to 20 URLs per call. The same list then fits into three calls: 20 URLs, another 20, and a final 5.

*Handling a failure.* Imagine that one address in the second batch fails. Because `read_urls` has per-URL error isolation, the failure does not block the other 19 URLs in that call.

*Popular pages.* Some of the 45 pages may be ones that many other agents also want. Lyrenth's listing says that reads resolve through its shared cache, so a page in wide demand is served without hammering the origin, which is the site where the page is hosted.

*What backs the reads.* Lyrenth states that the plugin is backed by a web index that it built independently. By the company's account, the index holds over 1.9 billion pages and adds about 50 million more each day.